**A colleague's MCP tunnel compose file has a `setup` service and the one I inherited doesn't. Is mine broken?**

Probably not. MCP tunnels on Claude Platform (research preview) have two Docker Compose installs, and the manual one, "without programmatic access", has no `setup` service. It's meant for cases where **Set up programmatic access** wasn't turned on, and for local development and testing. You perform the provisioning yourself:

1. Get the tunnel token and domain from the Claude Console.
2. Generate a CA and a server certificate (`openssl` 1.1.1 or later).
3. Register the CA in the Console.
4. Write the proxy config, `config/mcp-proxy.yaml`.
5. Write `docker-compose.yaml`.
6. Run `docker compose up -d`.

Manual provisioning always starts from a tunnel created in the Console. Programmatic access is the recommended path, and it needs a host with an OIDC identity provider.